**`SELF_HOSTED_RUNNER_AGENT_PROXY_URL` and the CA variables**

`SELF_HOSTED_RUNNER_AGENT_PROXY_URL` gives a Claude Code self-hosted runner the address of the self-hosted Agent Proxy (public beta). The example `claude-runner.service` systemd unit, for Debian or Ubuntu on x86-64, sets it to the proxy host on port 8443. Three certificate variables sit beside it: `NODE_EXTRA_CA_CERTS` names the Agent Proxy CA file, while `SSL_CERT_FILE` and `REQUESTS_CA_BUNDLE` share one path.

```ini
Environment=SELF_HOSTED_RUNNER_AGENT_PROXY_URL=https://<proxy-host>:8443
Environment=NODE_EXTRA_CA_CERTS=/etc/ssl/agent-proxy-cas.pem
Environment=SSL_CERT_FILE=/etc/ssl/certs/ca-certificates.crt
Environment=REQUESTS_CA_BUNDLE=/etc/ssl/certs/ca-certificates.crt
```